Claude Sonnet pairs strong coding ability with fast text generation, and that pairing is what makes this Claude model family particularly valuable. Many developers appreciate that Sonnet can make precise edits to complex codebases without breaking existing functionality. It is the balanced member of the Claude lineup in intelligence, speed and cost, next to Claude Opus and Claude Haiku.